After each agent run, Kwame switches windows, types the build command himself, and copies the output into his next request. As a build engineer he would rather have the agent type those commands.

The `Bash` tool in the Claude Agent SDK is what runs commands in the terminal. Adding it to the allowed tools pre-approves it. With the TypeScript SDK, Kwame puts this in his `query` call:

```typescript
options: {
  allowedTools: ["Read", "Glob", "Bash"],
  permissionMode: "acceptEdits"
}
```

A Python project expresses the same configuration this way:

```python
options = ClaudeAgentOptions(
    allowed_tools=["Read", "Glob", "Bash"], permission_mode="acceptEdits"
)
```

In both languages, `acceptEdits` is the permission mode that auto-approves file changes. The three listed tools are pre-approved, but they are not the only ones available, because the agent can still call others, subject to the permission mode.